Before a vote on classroom technology, a school board member wants to hear how a vendor describes its own priorities and its relationship with the company that supplies its models. For MagicSchool, the K-12 AI platform that uses Claude to power student-facing tools such as tutoring, study tools and chatbots, there is a statement on record. Keanon O'Keefe, MagicSchool's Senior Product Manager for AI Trust, Safety, and Quality, said in a Q&A with Anthropic: "MagicSchool and Anthropic share similar values and methodologies with advancing AI and its impact on people." He added that MagicSchool focuses on creating healthy and safe AI interactions that drive meaningful value. O'Keefe made these remarks when asked what the company's approach to safety lets it do that it couldn't before. They are his characterization of the two companies.